# Decision guide: choosing how to test a Claude Code skill

Testing a skill in Claude Code rests on a baseline comparison, which means running the same prompts with the skill available and with it turned off. The right method depends on where the skill comes from and what you need to learn.

| Situation | Use |
| :- | :- |
| Personal or project skill, compared by hand | `"off"` in `skillOverrides` for the skill-off run |
| Skill provided by a plugin | `claude plugin eval` |
| CI should fail when a plugin's skill scores poorly | `claude plugin eval` |
| Refining one skill inside a conversation | skill-creator plugin |
| Checking whether an edit helped | skill-creator version comparison |
| Skill fires on the wrong requests | skill-creator description tuning |

**Plugin skills.** `claude plugin eval` runs each prompt in an isolated session, with the plugin and again with no plugin loaded. Scoring comes from graders, which you can define yourself or have the command write for you. A score below a threshold makes it exit non-zero, and that exit code is what lets CI gate on the result.

**Edits.** The version comparison in skill-creator is a blind A/B between two versions of the skill. Run it before committing a change to confirm that the new version is better.

**Triggering.** Description tuning generates prompts that should trigger the skill and prompts that should not, measures the hit rate, and proposes edits to the description when the skill activates on the wrong requests.

**One constraint on mixing tools.** The skill-creator plugin has its own `evals/evals.json` format. It can't be swapped with the format of `claude plugin eval` in either direction.